A finance analyst asks the company's Go developer for a monthly view of Claude spending split by product, plus per-person activity figures. Until now they have assembled it by hand in a spreadsheet.

The usage and cost reports and the analytics reports supply these figures, and two releases of the Anthropic Go SDK extended them. Version 2.22.0, released on 2026-12-14, added chat and session tags to the usage and cost reports and added Claude Meetings to their product filter. Version 2.25.0, released on 2026-12-18, added Claude Science to that product filter. It also added connector file upload and download counts to user analytics, and each user's tagged request count to the analytics users report.

With 2.25.0 or later, the developer can filter the usage and cost reports by either product and pull the per-user counts.